"Solve, don't defer" is a rule for scripts bundled in an Agent Skill: the script handles error conditions itself and does not defer them to Claude. This Python function creates a missing file and falls back to a default when access is denied, where a bare `return open(path).read()` would simply fail.

```python
def process_file(path):
    """Process a file, creating it if it doesn't exist."""
    try:
        with open(path) as f:
            return f.read()
    except FileNotFoundError:
        print(f"File {path} not found, creating default")
        with open(path, "w") as f:
            f.write("")
        return ""
    except PermissionError:
        print(f"Cannot access {path}, using default")
        return ""
```